School timetables are assembled by an agent with a custom `task_list` tool for laying out its steps. Guidance from a stronger model arrives only after the list is written, so the steps don't reflect it.

The guidance comes from the advisor tool (beta, header `advisor-tool-2026-03-01`), which lets the executor model consult an advisor model. When an agent also exposes a planner-like tool such as a todo list, the executor should be prompted to call the advisor first, so that the advisor's plan funnels into the planner.

Anthropic's suggested system prompt reinforces calling early, but the funnel-in sentence naming the planner tool is the developer's to write. Placed after the suggested blocks, it could read:

```text
Call advisor before task_list, and build the list from the advisor's plan.
```

An agent with several planner tools points the sentence at all of them.